Which Claude models let a developer tune token spending per response? Among IDs with a 4.x version, they are `claude-opus-4-5-20251101`, `claude-opus-4-6`, `claude-sonnet-4-6`, `claude-opus-4-7` and `claude-opus-4-8`. Version 5 adds `claude-fable-5`, `claude-mythos-5`, `claude-opus-5` and `claude-sonnet-5`. The 5.1 and 5.2 IDs are `claude-fable-5-1`, `claude-mythos-5-1`, `claude-fable-5-2` and `claude-mythos-5-2`. From 5.5 and 5.6 come `claude-opus-5-5`, `claude-sonnet-5-5`, `claude-haiku-5-5`, `claude-opus-5-6` and `claude-sonnet-5-6`. Finally, `claude-mythos-preview` qualifies as well. All of these support the effort parameter on Claude Platform.